**My teardown code archives the session, then blocks on the stream until each run reports ended. It hangs forever. What am I missing?**

Those events never come over the stream after an archive. In Claude Managed Agents (beta), an accepted archive ends each dynamic workflow run still open with `result.type: "stopped"`, but the run's `workflow_run.status_ended` isn't delivered on the event stream. The same holds for the `phase_ended` event of any workflow phase that was still open. To read them, list the session's events after archiving. You can also reverse the order: ask the agent to stop its runs, wait for each `workflow_run.status_ended`, and archive once the session is `idle`. That order also avoids the 400 the server might return while a run is open.